To have Claude produce an Excel workbook through the API, the request has to list the Excel Skill in its container. The Claude Cookbook's financial applications notebook (October 15, 2025) does this with the Anthropic Python SDK (2.0.0 or later), three beta flags and the code execution tool. Its `create_skills_message` helper wraps the request below and names the downloaded files with `prefix="financial_dashboard_"`. The list entry that enables Excel output carries the skill ID `xlsx`.

```python
skills = [{"type": "anthropic", "skill_id": "xlsx", "version": "latest"}]

response = client.beta.messages.create(
    model="claude-sonnet-5-5",
    max_tokens=4096,
    container={"skills": skills},
    tools=[{"type": "code_execution_20250825", "name": "code_execution"}],
    messages=[{"role": "user", "content": financial_dashboard_prompt}],
    betas=[
        "code-execution-2025-08-25",
        "files-api-2025-04-14",
        "skills-2025-10-02",
    ],
)
```